A blank file named "reviewer" has been open on a developer's screen all afternoon. He works for a beekeeping supply store and wants a second program to look over what the inventory agent did, but he is unsure what to ask it or how to wire it up.

For Claude Managed Agents (beta), this kind of program is an offline reviewer: an optional job you run apart from the reviewed sessions, in which Claude reads each session's events after they are written and flags behavior beyond what the agent was granted.

He does not need to design it from nothing. The security review recipe in the Claude Cookbook supplies three things: a review prompt, setup steps, and working code. It is at platform.claude.com/cookbook/managed-agents-cma-agent-security-review.